Tenant restrictions, a network's list of allowed organization IDs sent in the `anthropic-allowed-org-ids` header, already apply to the parent organization console at admin.claude.com. This console belongs to Claude centralized management, in beta on Enterprise plans. A network that uses tenant restrictions should keep the parent organization ID, found on the console's General page, on that list. The child organization IDs must stay listed too, because the parent's ID doesn't cover them.